**Do I go straight from my raw file to training in the scvi-tools skill's example, passing `raw.h5ad` to the training script?**

No. In the example workflow of the scvi-tools skill, from Anthropic's Bio-Research plugin, training reads the prepared file, and two commands come before it:

```bash
python scripts/validate_adata.py raw.h5ad --batch-key batch --suggest
python scripts/prepare_data.py raw.h5ad prepared.h5ad --batch-key batch --n-hvgs 2000
python scripts/train_model.py prepared.h5ad results/ --model scvi --batch-key batch
```

The first command validates `raw.h5ad`. The second performs quality control and highly variable gene (HVG) selection, with `--n-hvgs 2000`, and writes `prepared.h5ad`. Only then does the third command train an scVI model, chosen with `--model scvi`, using `results/` as its output directory. All three commands carry the same `--batch-key batch` option.